**Questions and answers on Anthropic's Code Modernization Playbook**

**Why do organizations put off modernizing their code, according to the playbook?**
Other projects feel more urgent. Anthropic's playbook says that even when teams recognize modernization as the right direction, the near-term cost of delaying those more pressing projects is often too high.

**Does modernizing mean halting feature work?**
The playbook says no. It presents agentic code modernization, which relies on agentic coding tools, as the way to avoid picking between updating a codebase and shipping new features.

**What do agentic coding tools do?**
As the playbook describes them, they embed powerful coding models directly into development workflows. That gives them deep codebase awareness and lets them securely edit files and run commands within existing development environments.

**What has changed because of them?**
The playbook's claim is that recent advances in these tools let development teams attempt modernization projects that had previously been deemed too complex, risky or resource-intensive.

**Which tool and models does the playbook name?**
It names Claude Code, which it described as leveraging advanced coding models like Sonnet 4 and Opus 4.1. The playbook characterized the emergence of tools like Claude Code as a paradigm shift in the way organizations approach transforming their legacy systems.

**Who is the playbook for, and what does it cover?**
It addresses technical leaders. It offers them strategies for identifying modernization opportunities with a high return on investment that fit strategic business objectives. It also covers how to secure executive buy-in and funding with a business case that puts numbers on both the costs of inaction and the value of transformation.